Is the mark still in use, is the patent still valuable, does the domain still matter? Those questions make IP renewal a business call, and in Anthropic's claude-for-legal repository they are answered by the business and the attorney. What the tooling contributes is the deadline and the cost of renewing, without a verdict either way. That limit is written into `/ip-legal:portfolio`, the portfolio tracking skill of the ip-legal plugin.